**Could someone paste a complete shell command that puts a workload authorization grant credential into my vault over HTTP?**

This cURL call adds a `wag` credential for Claude Managed Agents (the feature is in beta and available by request):

```bash
curl --fail-with-body -sS \
  https://api.anthropic.com/v1/vaults/vlt_011CZkZDLs7fYzm1hXNPeRjv/credentials \
  -H "Authorization: Bearer $(ant auth print-credentials --access-token)" \
  -H "anthropic-version: 2026-10-21" \
  -H "anthropic-beta: managed-agents-2026-04-01" \
  -H "content-type: application/json" \
  -d '{
    "display_name": "Tickets",
    "auth": {
      "type": "wag",
      "mcp_server_url": "https://mcp.example.com/mcp",
      "scope": "tickets:read"
    }
  }'
```

Swap in your vault ID, MCP server URL and scopes. The `Authorization` header here takes a token from CLI sign-in, though any supported credential works in its place (Workload Identity Federation or a Developer API key, but not an Admin API key).